**Design note: sample inputs for a `get_weather` tool in the Claude Messages API**

Our `get_weather` tool takes a required `location` string and an optional `unit` string limited to `celsius` or `fahrenheit`. We want Claude to see how both parameters are meant to be filled in, so the definition gains an `input_examples` array beside its `name`, `description` and `input_schema`:

```json
"input_examples": [
  {"location": "San Francisco, CA", "unit": "fahrenheit"},
  {"location": "Tokyo, Japan", "unit": "celsius"},
  {"location": "New York, NY"}
]
```

**Why this field fits.** `input_examples` is optional, and its entries are concrete, valid inputs that show Claude how to use a tool more effectively. Optional parameters are one of the situations where it is particularly useful, along with nested objects and format-sensitive inputs. Ours is a user-defined tool, which supports the field.

**Why these three entries.** The first two show each allowed `unit` value. The third drops `unit` entirely, which demonstrates that a call with `location` alone is well formed. The API includes all three in the prompt next to the schema, and Claude can treat them as patterns for its own calls.

**Token budget.** All three entries hold flat values, and an example of that kind adds about 100 input tokens. An example with nested objects would add about 200.

**Validation.** Our test suite checks each entry against `input_schema`. An invalid example normally draws a 400 error from the Claude API, but we do not rely on that. If the schema later gains a `pattern`, the API's check is skipped and a faulty example would reach Claude.